**We're an AWS shop and I see two ways to get Claude there. What separates them?**

They are two different platforms. Claude Platform on AWS (P-AWS) is operated by Anthropic and has same-day parity with the first-party Claude API. Amazon Bedrock is a third-party platform, in the same category as Google Cloud Vertex AI and Microsoft Foundry.

The difference shows in feature support. Web search and web fetch are GA on Claude Platform on AWS but not supported on Bedrock. Message threads are in beta on Claude Platform on AWS (beta `message-threads-2026-08-12`) and unsupported on Bedrock. Check each feature for the specific platform you choose, since a status for one doesn't transfer to the other.